**Why a listed repository with `ref: "main"` can still be refused**

A Claude Code marketplace source that specifies `ref: "main"` is not covered by an allowlist entry that names the right repository but omits `ref`. For `git` and `github` sources, three things have to line up: the repository or URL, the ref, and the path, with a field counting as matched when neither side has it. Sources of type `url` are simpler, since only the URL is checked and request `headers` are ignored. These are the matching rules of the managed setting `strictKnownMarketplaces`, where a ref-specific entry looks like this:

```json
{ "source": "github", "repo": "your-org/approved-plugins", "ref": "main" }
```